A newly hired deputy general counsel at a bank receives a report comparing a changed rule with company policies and wants to know where to look first.

A full report from the `policy-diff` skill (regulatory-legal plugin, Anthropic's claude-for-legal repository) follows a fixed order. It opens with a work-product header that differs by role, then gives the regulation's name and link, its effective date and the number of requirements extracted. Next comes the bottom line: how many gaps need action by what date, and the top 3. A summary table follows:

```markdown
| # | Requirement | Policy affected | Gap | Owner |
|---|---|---|---|---|
| 1 | [short] | [policy name or "none"] | None/Partial/Full | [name] |
```

After the table come the detailed diffs for each requirement, any new policies needed, and a list of no-gap requirements showing what is already covered.